Not every Claude for Government Config setting accepts a value for a directory group. Anything reserved for tenant administrators can't be set for a group. Four further settings take values from the tenant and from the organization, yet from neither tenant-wide group settings nor organization group settings. Those four are **Tenant usage keys**, **Analytics API**, **Organization Analytics connector**, and **Organization instructions**.